**Beta headers in practice: the case of `compact-2026-09-04`**

Claude Platform opens some functionality before it joins the standard API. A beta header is the way a request opts in: it grants access to experimental features and new model capabilities ahead of their standard release.

Keep-tail compaction is one such feature. An application summarizes the early part of a conversation and sends the most recent turns, unaltered, behind the summary block. It belongs to the Messages API, has beta status, is limited to select models, and requires the header value `compact-2026-09-04`. The compaction request and the request that follows the summary both carry it. With the Python SDK, the value goes in the `betas` argument:

```python
response = client.beta.messages.create(
    model="claude-opus-5-6",
    max_tokens=8192,
    betas=["compact-2026-09-04"],
    messages=history,
)
```

The beta reaches the Claude API, Amazon Bedrock, Amazon Bedrock (bedrock-runtime), Claude Platform on AWS, Claude Models on Google Cloud (Google managed) and Microsoft Foundry, whether hosted on Anthropic or on Azure. Each of these has its own set of supported models, so the header alone does not establish that a given model is covered.

Amazon Bedrock (bedrock-runtime) carries a special instruction. There the feature is reached through the InvokeModel API, and `compact-2026-09-04` travels in the request body. The sixteen models covered on `bedrock-runtime` are:

- Claude Fable 5.2, Fable 5.1 and Fable 5
- Claude Mythos 5.2 and Mythos 5.1
- Claude Opus 5.6, Opus 5.5, Opus 5, Opus 4.8, Opus 4.7 and Opus 4.6
- Claude Sonnet 5.6, Sonnet 5.5, Sonnet 5 and Sonnet 4.6
- Claude Haiku 5.5

Claude Mythos 5 and Claude Mythos Preview are not on that list.